A pass rate near 95% was available at two prices on 463 problems from Anthropic's SWE-bench Pro subset, the ones whose reference solutions work without network access. Claude Fable 5.2 with effort at `low` got to 94.6% and cost $0.39 USD per solved task. The cheaper route paid $0.30 USD for 95.5%, and the same model at its default effort had already reached 93.1% for $0.22 USD. That lower-cost model at a similar pass rate was Claude Opus 5.5, run at `high` for the 95.5% result.